**Q: I've handled plenty of TLS. For a Claude Enterprise MCP tunnel, I only need the server certificate to be right, correct?**

No, that's half of it. The certificate requirements for MCP tunnels in Claude Enterprise set rules for your CA (the certificate authority) as well as for the server certificate. Check both against https://platform.claude.com/docs/en/agents-and-tools/mcp-tunnels/claude-enterprise/certificate-requirements before relying on them.

Two related points help. Revoking an unused CA is one of the setup repairs. Also, if you still run a research preview tunnel marked "This is a beta tunnel", its server certificate expires after 90 days. Until you replace that tunnel, check that renewal runs on Helm or Docker Compose.